`STATES.md`, the checklist for the state Medicaid policy crawl in the fraud-detection skill of Anthropic's healthcare plugin, gets updated after Claude writes a state's `<state>.json` config. The state's row is flipped from `[ ]` to `[x]`, and three items are filled in: the index URL, the PDF count and a one-line note. The sample note in `CRAWL.md` reads "TMHP portal, login-gated for fee schedules but manuals are public".